A developer at a ski-rental chain is generating a mock server for integration tests. The booking assistant reaches inventory tools on private Model Context Protocol (MCP) servers, and each mocked Claude API route carries a comment summarizing its published data-handling status. One route is still blank: `/v1/tunnels`.

That endpoint belongs to MCP tunnels on Claude Platform, the research-preview feature that connects a workspace to private MCP servers. Two statuses apply to it, and they match. Zero data retention (ZDR) is marked "Not eligible," and HIPAA is marked "Not eligible" too. The comment can read:

```text
/v1/tunnels (MCP tunnels, research preview): ZDR not eligible; HIPAA not eligible
```

The research-preview label belongs in the comment as well, since Anthropic provides MCP tunnels as-is, with no uptime, support or continuity commitment, and may modify or discontinue them at any time.